Customers of a spreadsheet-repair service report that nothing happens when they submit a file, and reopening yesterday's job stalls too. The service runs on self-hosted Claude Managed Agents on GKE. Its cluster reached 1.37.2-gke.1325000 while the move to the Agent Sandbox `v1beta1` API was unfinished.

The dispatcher, which polls the server for work and gives each session a sandbox pod, is the place to look:

```bash
kubectl -n cma logs deployment/cma-dispatcher
```

The message `failed to convert object version` matches a known cause: a resource type still records `v1alpha1` as a stored version. For as long as that record stands, no sandbox starts and none resumes, which explains why new and older jobs both hang. The remedy is to fix the stored versions. That fix could make every object of a type unreadable, so it may call for Google Cloud support first.